Knowing one number, the monthly total that a customer says they pay for the Claude API, does not entitle a cost analysis to headline its savings in dollars. Without usage and cost reports, the analyst states what share of the bill each change could remove at most. Converting that share into money counts as the customer's own arithmetic, so it appears as an aside: "(~ $Y at your reported $X/mo)". This is the "% of current bill" tier, which also covers analyses built on app-side `usage` logs.